`PluginMarketplaceValidationPluginErrorObject`, `PluginMarketplaceValidationPluginWarning` and `PluginMarketplaceValidationPluginWarnings` are three object types in the Claude API's Plugin Marketplaces reference, defined for marketplace validation. Validation there means checking whether a plugin marketplace would synchronize into claude.ai without connecting or storing it. The second and third names differ only by a final "s", and they are separate types.